**I assumed 15 days was the retention limit for Security posture activities. Can I backfill older ones into a new SIEM?**

You can. Fifteen days is only the look-back window of the daily re-read, and the Compliance API Activity Feed keeps activities for 6 years. If your integration has no recorded start time for a completed daily re-read, set `created_at.gte` as far back as you need. Expect one boundary on what comes back: the feed holds only Security posture changes made since it began recording these activities for your organization. A change to an attestation from before that point is absent no matter how early the timestamp is, and the result can be an empty `data` array.